**`hosts`, `methods`, `updated_fields`: all empty on our Claude Tag credential and rule events. Why?**

Check whether your organization uses a customer-managed encryption key. If it does, or if it couldn't be checked for one, Claude Tag's credential events and rule events in the Activity Feed omit the details of the change. Rule events are the ones for domain entries and for the hosts and paths that get a Bundle credential.

The IDs stay in place, but fields such as `updated_fields`, `hosts`, and `methods` are empty regardless of what was changed. In that situation an empty field tells you nothing about the edit, so don't interpret it as "nothing changed." The Claude Tag API is beta and open only to Claude Enterprise organizations.